Lucía looks after phone hardware across a hotel group. This week she must give one unit to the lobby, update the firmware on others, and remove a broken one for which she has only the maker's name and hardware address.

For Zoom Phone Appliance (ZPA) devices, the Zoom Meetings API has five endpoints under the Devices tag, according to the partner-built Zoom plugin's reference in Anthropic's anthropics/knowledge-work-plugins repository:

```
POST   /devices/zpa/assignment
GET    /devices/zpa/settings
POST   /devices/zpa/upgrade
DELETE /devices/zpa/vendors/{vendor}/mac_addresses/{macAddress}
GET    /devices/zpa/zdm_groups/{zdmGroupId}/versions
```

The `assignment` call assigns a device to a user or common area, which covers the lobby. The `settings` call gets ZPA settings by user ID. Lucía reads ZPA version info from `versions`, and `upgrade` upgrades ZPA firmware or the app. The DELETE call removes a ZPA device by vendor and MAC address, the two details she holds for the broken unit.